**Finding the Zoom plugin skill for phone, chat, support and diagnostics**

Checking a browser, device and network before joining calls for `probe-sdk`. Zoom Phone work, whether Smart Embed, the Phone API, webhooks or URI flows, goes to `phone`, and Team Chat apps go to `zoom-team-chat`. Collaborative browsing for support uses `zoom-cobrowse-sdk`, Contact Center apps and channel integrations use `contact-center`, and Virtual Agent chatbots for web or mobile use `virtual-agent`. This mapping is given by `zoom-general`, the cross-product reference skill of the Zoom plugin in Anthropic's knowledge-work-plugins repository.